# Code Review: Python SDK Client for an EKS Pod Using Workload Identity Federation

A pull request adds Claude API access to a pod on Amazon EKS through Workload Identity Federation (WIF), in which the Anthropic Python SDK trades a Kubernetes-projected token for an access token. The submitted code:

```python
import os

import anthropic
from anthropic import IdentityTokenFile, WorkloadIdentityCredentials

client = anthropic.Anthropic(
    credentials=WorkloadIdentityCredentials(
        identity_token_provider=IdentityTokenFile(
            os.environ["AWS_WEB_IDENTITY_TOKEN_FILE"]
        ),
        federation_rule_id=os.environ["ANTHROPIC_FEDERATION_RULE_ID"],
        organization_id=os.environ["ANTHROPIC_ORGANIZATION_ID"],
        service_account_id=os.environ["ANTHROPIC_SERVICE_ACCOUNT_ID"],
        workspace_id=os.environ.get("ANTHROPIC_WORKSPACE_ID"),
    ),
)
```

**Blocking: this is the wrong token.** `AWS_WEB_IDENTITY_TOKEN_FILE` holds the default token from IAM roles for service accounts (IRSA), and its audience is `sts.amazonaws.com`. Don't reuse it here. An `aud` that disagrees with the federation rule is the most common reason an exchange fails on EKS. Project a separate token with `audience: https://api.anthropic.com`, mount it so that the file is at `/var/run/secrets/anthropic.com/token`, and read that path from the Anthropic variable:

```python
identity_token_provider=IdentityTokenFile(
    os.environ["ANTHROPIC_IDENTITY_TOKEN_FILE"]
),
```

**Approved: the structure.** `IdentityTokenFile` and `WorkloadIdentityCredentials` are both imported from `anthropic`. The SDK takes the identity token from the file and performs the exchange and the refresh itself.

**Optional: remove the arguments.** The SDK picks up the federation environment variables automatically. If the Pod spec defines `ANTHROPIC_IDENTITY_TOKEN_FILE`, `ANTHROPIC_FEDERATION_RULE_ID`, `ANTHROPIC_ORGANIZATION_ID`, `ANTHROPIC_SERVICE_ACCOUNT_ID`, and `ANTHROPIC_WORKSPACE_ID`, the client needs no arguments at all:

```python
import anthropic

client = anthropic.Anthropic()
```